**Outgrowing the Compliance API's per-minute allowance**

When an integration's normal workload will not fit into 600 Claude Compliance API requests per minute, the step to take is to contact your Anthropic representative about a higher limit. Adding keys under the same parent organization does not help, since they all draw on one budget. You can recognize the condition from the refused calls: they come back with status 429 Too Many Requests, and the JSON body's `error` object has the type `rate_limit_error`.